**Q: I've been building a little meeting bot on Windows, and sometimes it can't get in because of the meeting itself, like it's over or full or the host isn't there yet. Does the Zoom SDK tell these apart?**

It does, according to the Zoom plugin's troubleshooting guide for the Windows Meeting SDK. Code 6, `MEETING_FAIL_MEETING_OVER`, means that the meeting has ended, so join a different one. Code 7, `MEETING_FAIL_MEETING_NOT_START`, means that it hasn't started, and you wait for the host to start it. Code 9, `MEETING_FAIL_MEETING_USER_FULL`, means that the meeting is at capacity, and the options are to wait for a slot or use livestream. A separate case is code 10, `MEETING_FAIL_CLIENT_INCOMPATIBLE`: the SDK version is incompatible, and the fix is to update the SDK.